Runway Dev, a plugin in the Claude marketplace, offers management features once it is connected to a user's Runway Dev account. The user can manage Model Routers and can manage real-time avatars that already exist. The plugin also lets the user inspect routing decisions that have been recorded. All three of these capabilities work through the account connection.